Facing a blank page, a developer does not have to compose the first Claude prompt by hand. A draft can be generated, which supplies one of the three things that Anthropic's prompt engineering guidance assumes, alongside success criteria and empirical tests. The tool for this is the prompt generator notebook, known as the metaprompt recipe from the Claude Cookbook. It opens in Google Colab and is stored as `misc/metaprompt.ipynb` in the GitHub repository `anthropics/claude-cookbooks`.